**Q: Our gateway passed the Claude Tag connection check, so Claude can start calling it right away, can't it?**

Not yet. Passing the check only registers the gateway. Claude uses it once two more things are in place. First, add the gateway to an Access bundle attached to the scope of the channels that should use it. Second, name the gateway's address in that scope's custom instructions so Claude knows it exists. The README of the Claude Tag gateway sample (anthropics/claude-tag-wif-gateway-sample) gives this example instruction, in which the address is a placeholder for your own:

"Internal APIs are behind https://gateway.example.com. Call GET /list-services there to see what is available."